**I'm new to Zoom cobrowsing. What's a small settings object I can start with, and where does it go?**

The Cobrowse get-started guide in the Zoom plugin for Claude shows a minimal configuration for the Zoom Cobrowse SDK with two keys. One is `allowCustomerAnnotation: true`, which lets the customer draw. The other is `piiMask`, the data-masking setting that hides fields from agents, with `maskType` set to `'all_input'`.

The object goes in as the first argument to `ZoomCobrowseSDK.init` on the customer's page, ahead of the callback:

```javascript
const settings = {
  allowCustomerAnnotation: true,
  piiMask: { maskType: 'all_input' },
};

ZoomCobrowseSDK.init(settings, function ({ success, session, error }) {
  if (!success) console.error("SDK init failed:", error);
});
```